**Our deploy check calls the external key validate endpoint and passes whenever it gets HTTP 200. That means the KMS key is fine, right?**

No, and that check can let a broken key through. The Claude API's Validate External Key endpoint (beta organization API) can return HTTP 200 for a validation that failed. This is an example 200 response:

```json
{
  "error": "error",
  "status": "failure",
  "type": "external_key_validation"
}
```

The `status` field, not the HTTP status code, tells you whether Anthropic's encrypt/decrypt roundtrip against your KMS (key management service) key worked. Change the deploy check to parse the body and pass only when `status` is `"success"`. On `"failure"`, surface the message in `error`.